**Confirming that a new Claude Code skill triggers**

A freshly written skill can be exercised through automatic invocation or through direct invocation. For a skill about uncommitted changes, begin with a git project containing one minor modification and launch a session with `claude`. A question that fits the skill's `description`, like "What did I change?", checks that Claude picks the skill up by itself. Typing a slash plus the skill's name runs it explicitly, which for this example is `/summarize-changes`. Claude should answer with a brief account of the modification plus any risks.